Sending Claude Opus 5 traffic to Claude Fable 5.2 begins with one string in the Messages API request: where the code says `claude-opus-5`, write `claude-fable-5-2`. A Claude Mythos 5 application makes the equivalent edit, swapping `claude-mythos-5` for `claude-mythos-5-2`, once its organization has confirmed it has access to Claude Mythos 5.2, which is limited to organizations verified through Anthropic's verification programs. A Python example of each new value:

```python
model = "claude-fable-5-2"   # was "claude-opus-5"
model = "claude-mythos-5-2"  # was "claude-mythos-5"
```